**No determination under `auto` in Claude Managed Agents**

`auto`, the permission policy that has the server evaluate each Claude Managed Agents tool call, can pause a call because the server reached no determination about it. The pause works exactly like one under `always_ask`, the policy that holds calls for your approval. The client resolves it by sending a `user.tool_confirmation` event that names the triggering event's `sevt_...` ID and either allows or denies the call.

```json
{ "type": "user.tool_confirmation", "tool_use_id": "sevt_abc123", "result": "allow" }
```